Two questions come up while a hotel group's IT developer plans a wall display of how staff use Claude: how fresh can the numbers be, and how long a trend line can the display draw? The developer had assumed that a nightly batch and a private history table were unavoidable.

The Activity Feed of the Compliance API answers both questions. This feed is the organization's log of events such as authentication, chat creation and file uploads. A new event can be queried within 1 minute of occurring, so the display can refresh throughout the day. Organization activity is retained for 6 years, which covers multi-year trends. One limit applies to the starting point: apart from Access Transparency events, the feed goes back no further than the moment the Compliance API was first enabled for the organization.